The host is allowed and the settings change is live, so a developer at a campsite reservation site expects the agent to start checking pitch availability. He hasn't told the agent where the tools are, though, and his draft address begins with `http://`.

In self-hosted Claude Managed Agents, the allowlist only permits a connection. Giving an agent the tools of a Model Context Protocol (MCP) server takes a final step: add the MCP server's URL to the agent with the MCP connector. This comes after the host is in `mcp.allowed_hostnames` and the change has been applied.

The URL must use HTTPS. The single exception is a host that is a loopback address. His availability tools run on `mcp.example.com`, which is not a loopback address, so the URL he gives the connector needs to start with `https://`.